**Q: I assumed the Managed Agents session tool runner executes each custom tool call exactly once. Our `create_invoice` tool makes a new invoice every time it's called. Is that safe?**

No, because exactly-once execution isn't something you can count on. In Claude Managed Agents, custom tools are executed by your application, and the SDK's session tool runner (Python, TypeScript, Go) can do the executing for you. If the process dies while a tool is running, that tool runs again. A `create_invoice` call that was interrupted after it wrote the invoice would therefore produce a second one. Build your custom tools so that they are safe to repeat: here, have the tool check whether the invoice already exists before it creates one.